**Repairing the Agent Battle stack during a session**

When something breaks partway through Agent Battle, the Claude Managed Agents workshop where an agent plays Minecraft through a local bot, the repair is aimed at the infrastructure, and the participant's `AGENT` config is left as it is. That job is written up as instructions for Claude, with this front matter:

```
---
description: Figure out why the Agent Battle stack isn't working and fix it
---
```

The instructions are the `/cwc-fix` command, stored at `agent-battle/.claude/commands/cwc-fix.md` in anthropics/cwc-workshops on GitHub.